**Why track sent results in a dict? A list seems simpler.** *I'm new to async tools and writing my loop in Python.*

A dict keyed by `tool_use_id` gives you replacement for free. Anthropic's async tool loop tutorial for the Claude Messages API uses `last_results` this way, alongside the `messages` history list:

```python
last_results: dict[str, ToolResultBlockParam] = {}

def add_response(content: list[ContentBlock]) -> None:
    if content:
        messages.append({"role": "assistant", "content": content})
        last_results.clear()

def add_results(results: list[ToolResultBlockParam]) -> None:
    if last_results:
        messages.pop()
    for result in results:
        last_results[result["tool_use_id"]] = result
    messages.append({"role": "user", "content": list(last_results.values())})
```

Only a response with content gets stored and empties the dict. While the dict has entries, no response has followed those results. In that case `add_results` removes the last message, overwrites entries that share an ID, and appends the rebuilt `user` message.